After an evening of trip planning in Claude, Priya, a hospital pharmacist in Texas, has settled on a hotel and a flight for her parents' anniversary weekend. She has two remaining questions. Where does she actually make the reservation, and does it earn any loyalty rewards?

She planned with the Expedia plugin for Claude, and with that plugin the booking step takes place on Expedia. Searching and comparing happen inside Claude, and a user who is ready to book continues to Expedia to do so. That is also where the user earns Expedia One Key rewards.

The rewards carry a condition: they apply to eligible bookings. Priya therefore continues from Claude to Expedia, books there, and earns One Key rewards if her booking is an eligible one. The plugin is currently available for travelers in the US.